"Using LLMs to secure source code," a guide Anthropic published on May 27, 2026 about working with Claude Opus, gives discovery and verification opposite goals. Discovery optimizes for recall, so it should surface as many vulnerabilities as possible, unlikely ones included. Verification optimizes for precision, so it should exclude findings that are not actually exploitable. Anthropic reports learning this the hard way: when it asked discovery agents to verify their own findings as well, they filtered out true positives that a separate verification step would have confirmed.